**Code review question: our helper updates a Claude Tag allow entry with only the "new" methods it was passed. What breaks?**

The methods it wasn't passed disappear. In the Claude Tag API (beta, Claude Enterprise only), each list sent in a domain entry update replaces the stored list instead of merging with it. An allow entry permits `GET`, `HEAD`, and `OPTIONS` by default. If the helper sends `match={"methods": ["POST"]}`, the entry ends up with `POST` only, and those three are dropped. Have the helper send the full set:

```python
match={"methods": ["GET", "HEAD", "OPTIONS", "POST"]}
```

The rule holds for any list, including `match.hosts`. Leaving a field out altogether is different, because an omitted field keeps its value.